**`last_id` in List Models**

`last_id` is a top-level field in the response of List Models (`GET /v1/models`) in the beta Claude API. Its type is string or null, and it contains the last ID in the `data` list of models. The value serves as a pagination cursor for moving forward. Passing it as the `after_id` query parameter on a following request returns the page of results immediately after that model, which is the next page.